**Q: I made a derivative of a font under the SIL Open Font License 1.1. Am I allowed to credit the original designers by name?**

Yes, acknowledging their contributions is permitted. Condition 4 of the license, which the anthropics/skills repository reproduces in THIRD_PARTY_NOTICES.md, says the names of the Copyright Holder(s) or Author(s) shall not be used to promote, endorse or advertise any Modified Version, meaning a derivative like yours. Authors are the people who contributed to the font files. The condition makes two exceptions: acknowledging the contributions of the Copyright Holder(s) and Author(s), and use with their explicit written permission. Any promotional use of their names beyond acknowledgment needs that written permission.